Approved-company status removes one step from offering Enterprise Frontier Safeguards (EFS) on Claude Platform on AWS and Claude Models on Google Cloud (Anthropic managed): the request for access. Two other requirements stay in place. An admin accepts the terms, and the company holds off on the remaining setup steps until its Anthropic account team confirms that the organization can offer EFS to its customers.